IronFlock, a connector in the Claude marketplace, covers application management on edge devices as well as monitoring. Through it, users can deploy, update and manage applications across distributed edge devices. They can also keep watch on device health, troubleshoot applications and analyze system logs from within Claude.